Code execution and file creation is a setting in the Claude app that must be enabled before Claude can build working Excel dashboards. With it turned on, Claude can create workbooks that contain formulas, charts, conditional formatting and interactive elements. Anyone planning to ask Claude to visualize program data as an Excel dashboard should check in settings that it is enabled, because it is essential for that kind of output.